A video editor's Model Context Protocol (MCP) tool renders a finished clip, and the result is far too big to fit in the tool's response. Aiko, who wrote the server, also has a second tool whose reports can be fetched only with authorization. She is looking for the place where returning such files is being worked out.

Despite its name, the MCP File Uploads Working Group covers this. File downloads are its secondary goal: how an MCP tool returns a file that is too large for a JSON-RPC message (the message format carrying the response) or that needs authorization to fetch. Both of Aiko's cases match. She should set her expectations accordingly, because the group's upload work, on how users supply files to servers, takes priority over the download work.